Tomás ported a chart tool from his website into an MCP App, an interactive UI that an MCP server renders in Claude. On the website, a "Save image" link worked fine. Inside Claude, clicking it does nothing. He swapped the `<a download>` link for a `blob:` URL, then for a `data:` URL, and still no file arrived.

None of those three techniques can work there. An MCP App's UI runs in Claude in a sandboxed frame, where no download starts from an `<a download>` link, a `blob:` URL, or a `data:` URL. Each export has to go through `app.downloadFile`, a method in `@modelcontextprotocol/ext-apps` 1.1.2 or later. Tomás passes the image data to that method, and Claude asks the user to confirm before saving. He shows the control only when `app.getHostCapabilities()?.downloadFile` is set, because Claude doesn't offer downloads in every place his UI can appear.